**My PHP call to Claude succeeded and I have `$message`. How do I echo only the words of the answer?**

Walk through `$message->content` and test the class of each item. A Messages API reply is made of content blocks, and the Anthropic PHP SDK represents a block of text as `Anthropic\Messages\TextBlock`, whose `text` property holds the reply text:

```php
use Anthropic\Messages\TextBlock;

foreach ($message->content as $block) {
    if ($block instanceof TextBlock) {
        echo $block->text . PHP_EOL;
    }
}
```

Here `$message` is the value returned by `$client->messages->create(...)`. The `instanceof` check means the loop reads `->text` on text blocks alone, and appending `PHP_EOL` ends each printed block with a line break.